**I built a little file-editing assistant on Claude Haiku 3.5 using the text editor tool, and I have a handler for undo. What should the tool look like once I'm on Claude Haiku 5.5?**

Move to the version `text_editor_20250728`, whose tool name is `str_replace_based_edit_tool`. That is the text editor version to use when migrating Messages API code from Claude Haiku 3.5 or Claude Haiku 3 to Claude Haiku 5.5. Your undo handler is the part to revisit: `text_editor_20250728` has no `undo_edit` command, so any logic that depends on that command has nothing to match in this version. If your code dispatches tool calls by name, check that it recognizes `str_replace_based_edit_tool`.